Maren maintains an internal admin tool for a logistics company. A colleague left her a note with the ID of a webhook that belongs to the whole organization, and she wants to see how it is set up without hunting through old tickets.

The Claude API has an operation for this, Get Organization Webhook Endpoint. It retrieves one organization webhook endpoint, meaning a webhook endpoint owned by the organization rather than by a workspace, when given its ID:

```
GET /v1/organizations/webhooks/{webhook_endpoint_id}
anthropic-beta: webhooks-2026-10-07
```

Maren puts the ID from the note in place of `{webhook_endpoint_id}`. The API is in beta, so the `anthropic-beta: webhooks-2026-10-07` header is required, and a request without it returns `404`. Anthropic must also have turned the feature on for her organization, or she gets `404` as well. Organizations with HIPAA readiness enabled cannot use it.